Keep-tail compaction on the Claude API (beta) has no parameter for choosing which turns survive verbatim. The selection happens in the developer's own code through a cut point, a position in the message history. Every message before that position is sent in the compaction request and gets summarized. The message at the cut and everything later are kept and resent after the summary. Changing how much is kept means moving the cut.